Execution stays in your code when Claude needs a function that you wrote, for example an order-status check. Claude asks for the call, your program carries it out, and your program sends the result back. For Claude to make that request, the function must be described by an input schema along with a name and a description. Tools defined like this are called custom tools on Claude Platform.